**One-Shot and Multi-Shot Prompting with Claude**

Among the prompt engineering techniques available to developers who build with the Claude API, supplying examples is one of the most effective. The prompt includes sample input/output pairs, each consisting of an input like the ones Claude will receive and the response that should come back for it. These pairs guide Claude's responses to new inputs.

The technique has two names, which depend on how many pairs the prompt contains. In one-shot prompting, a single example establishes the pattern. In multi-shot prompting, several examples cover different scenarios.

Examples work because they show rather than tell. An instruction has to describe the desired result in words, and some requirements are subtle enough that they are hard to express that way. A sample output demonstrates the result directly, which makes the prompt much more reliable and helps Claude pick up on requirements that instructions alone might fail to convey.

Four situations benefit particularly from examples:

1. **Corner cases.** An example captures an edge scenario, meaning an unusual input whose correct handling is easy to miss.
2. **Complex output formats.** When the response must follow a specific JSON structure or a similarly detailed layout, a sample defines that format.
3. **Style and tone.** A sample response displays the exact voice that is wanted.
4. **Ambiguous inputs.** Where an input can be read in more than one way, an example demonstrates how to handle it.

Consider a developer who needs responses in a particular JSON structure. The developer could list each field in prose, or could include a sample input together with the finished JSON it should produce. The second approach puts the target itself in front of Claude.